To keep a batched request on your own account in an app that can also charge customers, you have a choice between stating it and leaving it unsaid. Leaving it unsaid means omitting the `billing_policy` field from the request in the message batch. Stating it means setting `bill_to` to `self`. Either one tells the Claude API that your organization pays, which is how batch requests should be sent under Linked billing, the beta feature of Claude Platform OAuth for customer-paid usage.